Anthropic's Claude Managed Agents product opened in beta on April 8, 2026. It was described as an agent harness, fully managed, for running Claude as an autonomous agent. Three things came with it: secure sandboxing, built-in tools, and streaming over server-sent events. Through the API, a developer could create agents, configure containers and run sessions. No endpoint was exempt from the beta header: every one of them required `managed-agents-2026-04-01`.